**What replaced `output_format` for structured outputs, and what's it called in Ruby? We're moving from Claude Opus 4.1 to Claude Opus 5.6.**

The value now belongs in `output_config.format`, and `output_format` is deprecated. The Ruby SDK spells it `output_config.format_`, with a trailing underscore. Java and PHP use `outputConfig.format`, while C# and Go use `OutputConfig.Format`.

Leaving the old parameter in the request body has a consequence: the API returns a 400 error unless the request adds the `structured-outputs-2025-11-13` beta header. That header keeps the deprecated form working, but moving the value to `output_config.format` is the actual migration step. Code coming from Claude Opus 4.5 needs the same update.